`contextual_bm25_index` is the Elasticsearch index that holds chunks for BM25 search in the Claude Cookbook guide "Enhancing RAG with contextual retrieval" (September 13, 2024). It lasts only for the hybrid search evaluation: the Python function `evaluate_db_advanced` deletes it in a `finally` block, after checking that the index exists. The variable `es_bm25` is the `ElasticsearchBM25` object that holds the client and the index name.

```python
finally:
    # Delete the Elasticsearch index
    if es_bm25.es_client.indices.exists(index=es_bm25.index_name):
        es_bm25.es_client.indices.delete(index=es_bm25.index_name)
        print(f"Deleted Elasticsearch index: {es_bm25.index_name}")
```